**Do I still need a switch statement on the tool name?**

*My hand-rolled loop for Claude has a big switch that maps tool names to functions. If I move to the SDK's tool runner, where do I register that dispatcher? We write C#, Go and Java.*

There is nothing separate to register. The tool runner, a beta SDK helper that runs tools when Claude calls them and manages the request/response cycle, keeps each tool's executable code together with its definition:

- **C#:** a `BetaRunnableTool` carries a `Definition` and a `Run` delegate.
- **Go:** `toolrunner.NewBetaToolFromJSONSchema` takes a handler function after the tool's name and description.
- **Java:** a `BetaRunnableTool` joins an input class to a lambda.

Each branch of your switch becomes one of those pieces of code, and you hand the finished tools to the runner.